A data engineer inherits a reporting script that fetches documents made by Claude through `client.beta.files`. A colleague's newer script fetches them through `client.files`. Before a cleanup, he wants to know which form is current and whether the older one has to change.

According to the Claude Skills Cookbook in the anthropics/claude-cookbooks repository, the Files API, which downloads and manages the files that Skills generate, is GA (generally available) in the Anthropic SDK 2.x. For that reason its calls live on `client.files`, and the cookbook's examples use that namespace:

```python
content = client.files.download(file_id="file_abc123...")
```

The cookbook adds that the older `client.beta.files` namespace still works. So the colleague's form matches where the calls live in SDK 2.x, and the namespace in the inherited script remains usable as well.